To join a live discussion about Model Context Protocol (MCP) transport bindings, a participant first needs to know when the meeting happens and how to get in. Both pieces of information are listed at `https://meet.modelcontextprotocol.io`. The meeting in question recurs weekly and belongs to the MCP Transports Working Group, which produces transport proposals, implementation evidence and guidance.